**Q: New to this. What records does the commercial-legal plugin keep for a contracts team, and what kinds of work does it handle?**

The orientation in its setup interview says that Anthropic's commercial-legal plugin maintains four things:

- A practice profile, containing playbook positions for your side (sales or purchasing) and an escalation matrix.
- A renewal register with cancel-by dates.
- A deviation log.
- A playbook proposal queue.

It runs commercial contracts work, namely NDAs, vendor agreements, SaaS subscriptions and renewals, against your team's playbook and escalation matrix. The plugin's README states that every output is a draft for attorney review, not a legal conclusion.